Letting users choose a look gives them control and also moves the design away from the model's default style. One prompt for this reads: "Before building, propose 4 distinct visual directions tailored to this brief (each as: bg hex / accent hex / typeface — one-line rationale). Ask the user to pick one, then implement only that direction." On Claude Opus 4.8, having the model propose options this way produces meaningfully different directions across runs, so it is the approach to adopt if you used to rely on `temperature` for variety in designs.